Emailing an invoice, estimate or purchase order to the customer is one of the follow-up tasks that a Claude user can carry out on QuickBooks Online or Xero books. Others are attaching supporting documents to any record, applying credits, turning a purchase order into a bill, and voiding or deleting entries that don't belong. These actions, alongside record creation and updates, appear in the marketplace listing for NumbersGame MCP.